The implementation workflow in plugin-dev's mcp-integration skill adds Model Context Protocol (MCP) integration to a Claude Code plugin in nine steps:

1. Choose the server type (stdio, SSE, HTTP, ws).
2. Create `.mcp.json` at the plugin root.
3. Use `${CLAUDE_PLUGIN_ROOT}` for all file references.
4. Document required environment variables in the README.
5. Test locally with `/mcp`.
6. Pre-allow MCP tools in relevant commands.
7. Handle authentication (OAuth or tokens).
8. Test error cases (connection failures, auth errors).
9. Document the MCP integration in the plugin README.